A legal operations manager at a hotel group is checking a tool before the legal team relies on it. He wants to know whether planning for a new country draws on what the team already told the tool about where its employees work.

It does. The `expansion-kickoff` skill in the employment-legal plugin of Anthropic's claude-for-legal repository tells Claude to begin by loading this file:

```
~/.claude/plugins/config/claude-for-legal/employment-legal/CLAUDE.md
```

From it Claude takes the jurisdictional footprint and the escalation table. The plugin builds these during its first-run interview, `/employment-legal:cold-start-interview`, which asks which states and countries have employees. As the second step, Claude loads the `international-expansion` reference skill and runs its full workflow. The company's configuration therefore comes first, and the expansion workflow follows it.